**A switch that works from Opus to Sonnet but not the other way**

Reasoning passes from Claude Opus 5.5 or Claude Opus 5 into Claude Sonnet 5.6, yet Sonnet 5.6's own reasoning reaches just one other model, Claude Opus 5.6. Reasoning from those two Opus models also carries to Opus 5.6 and to Claude Fable and Claude Mythos at versions 5.2 and 5.1. It doesn't carry to Claude Sonnet 5.5 or Claude Haiku 5.5. What travels in each case is the thinking block, and preserved thinking determines whether the new model can use it.